To free up storage, a college student removed the Claude app from her phone, then remembered that she had a Claude Pro subscription bought through it. With the app gone, she has no in-app "Billing" menu to tap. She can still unsubscribe through the app store's own instructions. For a Pro, Max, or Ultra plan bought in Claude for iOS, the App Store resource is titled "If you want to cancel a subscription from Apple." For one bought in Claude for Android, the Play Store resource is "Cancel, pause, or change a subscription on Google Play." She follows the one matching the platform she signed up on, at least 24 hours before her next billing date so the next period isn't charged.